Putting video on a web page in a Zoom Video SDK session takes three steps: start the camera, get a video element for a user and add it to the DOM, then detach it afterwards. In the code, `stream` is the media stream obtained after joining the session and `container` is the DOM node that holds the video.

```javascript
import { VideoQuality } from '@zoom/videosdk';

await stream.startVideo();
const element = await stream.attachVideo(userId, VideoQuality.Video_360P);
container.appendChild(element);

await stream.detachVideo(userId);
```

The Zoom plugin's `build-zoom-video-sdk-app` skill (anthropics/knowledge-work-plugins) is explicit about the middle step: the method to call is `attachVideo()`, not `renderVideo()`.